A geology field-notes assistant on Claude Opus 5.5 gets a preserved-thinking diagnosis from the Claude API that seems to say nothing: pattern `unknown`, kind `blocks_replaced`. Preserved thinking checks that the conversation before a replayed thinking block is unchanged, so something in the history moved.

Pattern `unknown` with kind `blocks_removed` or `blocks_replaced` means the history was shortened in a way the API does not name more specifically, or several edits landed at once. Run `prefix_diff.py` on the two requests and read its attribution lines, such as `messages[i..j] removed` or `replaced by 1 message(s)`.

The remedy is the one for truncation or compaction. Options include server-side compaction or context editing, simple compaction that replays nothing older than the summary, or a deterministic, recorded strip of the retained turns' thinking.